**Decision Guide: Routing a Request under the `quickdesign` Skill**

The `quickdesign` skill (anthropics/claude-plugins-community) directs Claude's use of the `quickdesign` CLI for AI video and image generation. Four questions sort most incoming requests.

**Is this a job for the skill at all?**
Invoke it for talking-avatar or UGC (creator-style) videos, multi-segment promos and explainers, and bulk or batch runs such as "do this for each of these 5 product photos". Image work also qualifies, whether that is an angle or state change, a product on white, a lifestyle composite, a brand-kit-styled creative or a composition from several product references. So does upscaling 720p or 1080p video to 1080p or 4K. Pure text generation, code edits and search belong to other tools.

**Does the user want to animate a single still?**
Stay on `seedance-2.0-r2v`, the reference-to-video model, and pass one `--reference-image`. The skill flags the name of `seedance-2.0-i2v` ("image-to-video") as misleading. Even with no speech and only one image, i2v adds nothing, and it gives up reference primitives that the next iteration of the task may require.

**Did the user just say "UGC video"?**
That phrase has two readings. One is a spoken creator clip driven by a script, with voice and lip-sync. The other is a motion-only beat, for instance an outfit-of-the-day (OOTD) reveal, b-roll, or animated stills that receive text overlays in post. Claude must bring this speech-or-silent choice to the surface and not decide it quietly.

**How should Claude ask about a choice?**
For the model picker, transition style, resolution, or whether to approve, regenerate or cancel a Nano Banana image edit, Claude calls the `AskUserQuestion` tool with a structured list of options. Free-form prose is not used for these gates, and the option Claude favors is listed first with the label `(Recommended)`.